**Claude Approvals titles about Code Review and classifiers**

Several titles of the **Claude Approvals** check mean that Approvals needs an answer from Code Review or from a classifier. **Waiting for Code Review**, **Waiting for repo/change_risk** and **Waiting for classifiers** ask only that you wait for the result. **A classifier had no result** and **A classifier has not run** are different: rerun the Claude Approvals check. These two titles can carry a name in place of "A classifier", as in **repo/change_risk has not run**, and the action is the same.